An infrastructure technician is placing a Claude Tag gateway on an older server whose clock tends to drift. He asks whether a little drift matters when the gateway decides that a token has expired.

It matters for anthropics/claude-tag-wif-gateway-sample. Claude Tag identity tokens live 10 minutes. The Claude Tag documentation allows up to 60 seconds of clock skew, meaning a difference between clocks, but this sample grants none. The setting in `gateway/auth.py` is:

```python
leeway=0
```

With no leeway, expiry is judged strictly by the gateway's own clock, and a token judged expired is rejected with a generic 401. The repository's README therefore says to keep the gateway's clock synchronized, so the technician should fix the server's time synchronization before running the sample there.